Rosters (listed delegates) and dynamic workflows (phased background runs of many agents) are both unnecessary for some Claude Managed Agents (beta) agents: simple ones, single-step ones, and those answering one question at a time with no fan-out. Two cases differ. A question-answering agent that delegates a question's reading to copies of itself fits a roster with `workflows: {"type": "disabled"}`. A team of helpers or specialists that the user asked for fits workflows enabled, unless the user declined workflows or asked to keep cost down. Workflows are unavailable on Amazon Bedrock.